**Why a `/claude-api build-eval` eval ends with a commit**

An eval for a Claude-powered application has three parts: a set of input examples, a runner that sends each input through the app, and a grader that scores each output. The first score it produces is the baseline. That number is worth something only when it can be compared with a later one, whether the later run comes on the next model, on next quarter's traffic or after the next prompt rewrite. An eval that can't be rerun has no use, so the `/claude-api build-eval` workflow closes by making the eval durable, which normally means putting it in the repository.

Doing that requires knowing where the pieces are. The workflow stores its artifacts in `.claude/hillclimb/<flow>/`, where `<flow>` names the flow being measured. Transcripts of the runs sit in `traces/` directories beneath it. The runner and the input files aren't necessarily there: they fit the existing layout of the codebase and may live in other folders, so they have to be gathered separately.

The recommended commit contains four things:

- the runner
- the inputs
- the grader
- `.claude/hillclimb/<flow>/`, with `traces/` left out

Transcripts are bulk output, and the default keeps them out of version control. The commit message should state which flow the eval covers and what the baseline score was. A developer reading the history months later can then see the number that a new run is being compared against without opening any files.